Commit access to a repository's `.claude/skills` directory amounts to a way of instructing an agent on a self-hosted Claude Managed Agents server, because the agent can follow skills stored there in its session's repositories. The server directs agents to that directory by default. An operator can stop that direction, though a skill remains discoverable and usable by an agent that lists the files. The switch is `git.repository_skills`, or `CMA_GIT__REPOSITORY_SKILLS`, changed from `true` to `false`.